A product manager shows a chart of quality scores over six months, with a sharp jump in the middle. A colleague recalls that someone rewrote the scoring instructions around then, but nobody can say which points used which wording.

The audit checklist in the eval-audit-and-sweep skill, from the "Picking the Right Model" workshop in Anthropic's cwc-workshops GitHub repository, says the grader should be versioned with the tasks. That covers the grader prompt, the rubric (the list of scoring criteria) and any normalisation code that cleans answers before comparison, all kept under version alongside the task set. The reason given is that scores from before and after a grader change are not comparable. If an eval reports trends over time, each data point should record which grader version produced it. With that field in place, the manager could tell whether the jump lines up with a grader change.